A support team lead at a cosmetics store notices that her chat window and her inbox fill up with very different messages and wonders whether that pattern is normal. Marcin Gwizdała, CTO of the customer service platform Tidio, described the same split in Anthropic's customer story. "Live chat is used when customers feel the issue is easy—like login problems, system bugs, or discount code failures," he said. Email in e-commerce, by his account, mostly concerns issues requiring action, such as "I want to return, what should I do?" Those requests often need to trigger specific business processes. Gwizdała added that emails "contain multi-paragraph explanations and require more nuanced understanding," with problems that are "more complicated and convoluted." Tidio's Claude-powered Lyro agent works on both channels.